# The Device Code Response in Zoom's Device Flow

Zoom's device flow divides its work between a person who approves the app and a device that waits for the result. As the zoom-oauth skill in the partner-built Zoom plugin (anthropics/knowledge-work-plugins) presents it, one response supplies both sides. The device sends `POST https://zoom.us/oauth/devicecode?client_id={CLIENT_ID}` with the header `Authorization: Basic {Base64(ClientID:ClientSecret)}` and receives:

```json
{
  "device_code": "DEVICE_CODE",
  "user_code": "abcd1234",
  "verification_uri": "https://zoom.us/oauth_device",
  "verification_uri_complete": "https://zoom.us/oauth/device/complete/{CODE}",
  "expires_in": 900,
  "interval": 5
}
```

Three fields serve the person. The app may show `user_code` and direct the user to `verification_uri` for manual entry, or it may direct the user to `verification_uri_complete`, which has the user code prefilled. Either way, the user then signs in and allows the app.

The remaining fields serve the device. `expires_in` gives the code 900 seconds, which is 15 minutes. `device_code` and the 5-second `interval` are the two inputs of the skill's JavaScript polling function:

```javascript
async function pollForToken(deviceCode, interval) {
  while (true) {
    await sleep(interval * 1000);
    
    try {
      const response = await axios.post(
        `https://zoom.us/oauth/token?grant_type=urn:ietf:params:oauth:grant-type:device_code&device_code=${deviceCode}`,
        null,
        { headers: { 'Authorization': `Basic ${credentials}` } }
      );
      return response.data; // Success - got tokens
    } catch (error) {
      const err = error.response?.data?.error;
      if (err === 'authorization_pending') continue;
      if (err === 'slow_down') { interval += 5; continue; }
      throw error; // expired_token or access_denied
    }
  }
}
```

Each pass waits `interval * 1000` milliseconds before posting to the token endpoint with axios. Only two error values keep the loop alive: `authorization_pending` repeats it unchanged, and `slow_down` repeats it with 5 added to the interval. Everything else, including `expired_token` and `access_denied`, is thrown.